**Running out of tokens, running out of time, or `pause_turn`**

A Claude API response can halt before the turn is done because its output filled `max_tokens`, because the server timeout arrived, or because it stopped with `pause_turn`. In each of the three situations the API can treat the halt as a pause and hand the client a token for picking the turn up again. That behavior belongs to Resumable Messages, a beta that a request enables with the `resumption-2026-10-08` header and `"resumption": {"type": "enabled"}`. It is intended for long responses.